**Which parts of the Secrets are hard-coded in the MCP tunnel chart's manual mode, names or keys?**

The keys. In manual mode (`setup.enabled: false`), the Anthropic Helm chart for MCP tunnels on Claude Platform (research preview) looks for `tunnel-token` inside the token Secret, and for `tls.crt` and `tls.key` inside the server certificate Secret. No value changes those three key names. What you can change is the name of each Secret, by pointing two values at whatever you created:

```yaml
external:
  tunnelTokenSecretName: search-tunnel-token   # must contain key: tunnel-token
  serverCertSecretName: search-tunnel-cert     # must contain keys: tls.crt, tls.key
```

Anthropic's example names are `mcp-tunnel-token` and `mcp-tunnel-cert`, and a renamed pair like the one above works as long as the keys inside stay the same.